**Q: I've run fixed-threshold alerts on our agents for a while and I'm wondering about the next step up. My understanding is that it's statistical detection where you can adjust how sensitive it is. Is that what Anthropic recommends?**

Yes. Anthropic's Zero Trust for AI agents guide defines the Enterprise tier of anomaly detection, the step above Foundation's threshold-based alerts, as statistical anomaly detection with tunable sensitivity. It has three parts. Statistical methods are applied to identify unusual patterns in agent behavior. Sensitivity is adjusted to balance the detection rate against false positives. Anomalies are correlated across multiple metrics. The guide presents Enterprise as the target for most organizations with significant deployments.